Balyasny Asset Management uses AI agents for merger-arbitrage analysis, its Chief AI Officer Charlie Flanagan said in September 2026. Once a deal is announced, agents build the initial deal-analysis package. They estimate how likely the deal is to close and how long it will take, extract the key economic and legal terms, identify conditions and milestones, and flag the areas that need investor judgment. Flanagan said the work used to take three to five days and now takes less than one. The agent runs for approximately 30 minutes, and a human reviews any material output before it is relied on.